"Prompt engineering techniques" is a section of the Claude Academy course "Claude with Google Cloud's Vertex AI", placed after Prompt evaluation and before Tool use with Claude. It opens with a lesson called Prompt engineering, then covers four techniques in separate lessons: Being clear and direct, Being specific, Structure with XML tags and Providing examples. A quiz on prompt engineering techniques comes at the end.